Orders at one plant live in NetSuite, while the shop floor runs its jobs in a separate production system, an MES, that only exports files. The production planner asks whether she must pick one system as the authority for everything.

She doesn't have to. In the ERP scope of the Claude for Manufacturing plugin's plant profile, the Source of truth line is recorded per entity, meaning per kind of data, so different entities can come from different places. The sample in the `onboarding` skill's `erp-scope.md` shows such a split:

```markdown
- **Source of truth:** items, sales orders - NetSuite connector; work orders -
  MES export
```

When a live ERP and an ERP export cover the same thing and their keys overlap little or not at all, the `data-consolidate` skill asks which is authoritative. Recording the answer per entity means it is asked once.